**Express + TypeScript MCP server. Where does the auth check go so Claude prompts for sign-in only on certain tools?**

It goes in the `POST /mcp` handler, ahead of the SDK transport. Anthropic's lazy-authentication example, built on `@modelcontextprotocol/sdk` over Streamable HTTP, extracts and validates the bearer token and then applies a gate:

```ts
const token = extractBearer(req);
const authed = await isTokenValid(token);

if (!authed && callsProtectedTool(req.body)) {
  res
    .status(401)
    .set("WWW-Authenticate", WWW_AUTHENTICATE)
    .json({
      error: "invalid_token",
      error_description: "Authentication required for this tool",
    });
  return;
}

const transport = new StreamableHTTPServerTransport({
  sessionIdGenerator: undefined,
  enableJsonResponse: true,
});
const mcp = buildMcpServer(authed ? "demo-user" : null);
await mcp.connect(transport);
await transport.handleRequest(req, res, req.body);
```

`callsProtectedTool` detects calls to account-only tools, `WWW_AUTHENTICATE` holds the challenge header value, and `isTokenValid` is a stub you must replace with real verification. Keep the `return` before the SDK, or the refusal becomes a `200` tool result and Claude won't start sign-in.